**The groundcover plugin for Claude: an overview**

The Claude plugin marketplace on claude.com carries a listing for a plugin called groundcover. According to that listing, the plugin has two purposes. One is to investigate production issues using authorized groundcover observability data. The other is to compose advanced queries in gcQL, the form of query written for groundcover's query tools. The word "authorized" is part of the stated purpose: the data that the plugin investigates is authorized groundcover data.

Three items come with the plugin. The first is a connector that shares the plugin's name, groundcover, and it connects to `mcp.groundcover.com`. The other two are components named `discovery` and `gcql-advanced`.

Of these two, `discovery` addresses the stage that comes before a query exists. Its job is to discover what groundcover holds, and the listing names five things that it looks for: fields, values, entities, metrics, and signal shape. This work is done ahead of writing a precise read-only query, so the component is described as a preliminary step and the query that follows it as one that only reads.

Several situations are given as reasons to use `discovery`. They include data that is unfamiliar, custom attributes, and telemetry that is specific to the infrastructure. A person investigating a production issue in groundcover data that they have not worked with before is in the first of these situations, since the fields and values that a precise query would refer to have yet to be found.